**New to Managed Agents. What is `agent_toolset_20260401` for?**

It is the `type` value of the entry that configures an agent's built-in tools. You place that entry in the `tools` array when you create an agent through the Claude API (`POST /v1/agents`, in beta with the header `anthropic-beta: managed-agents-2026-04-01`), and you use it to enable or disable groups of the tools the agent can use. For finer control, the entry has an optional `configs` array, where each item overrides the configuration of one tool, such as `bash` or `read`.

```json
{
  "tools": [
    {
      "type": "agent_toolset_20260401",
      "configs": [
        {"name": "bash", "enabled": false}
      ]
    }
  ]
}
```

Here the toolset has a single override, which turns off the bash tool.